A textile mill's developer assumes that a fabric-spec plugin build pushed from CI is held back until the security check clears. Meanwhile, an administrator's claude.ai edit is queued for that same check.

Versions uploaded through the Claude Enterprise Plugins API never wait for their content scan. The scan runs in the background, and the result is read from the version with `GET /v1/organizations/plugins/{plugin_id}/versions/{version}`. On an unpinned plugin the upload is normally served at once, which has two effects while scanning is on. Members lose the plugin until `content_scan` reads `completed` with `pass` or `warn`. Any wait is also canceled, so the administrator's waiting version is served only if someone chooses it.

To keep staff on the current version during the scan, pin the plugin first with `POST /v1/organizations/plugins/{plugin_id}` and `served_version_id`. A pin cannot be undone.